`md5` is a string field of `ArtifactRetrieveResponse`, the artifact version metadata object in the Claude Compliance API. Its value is the MD5 hash of the artifact content, computed on the UTF-8 encoded content and written in lowercase hex. The hash matches the `content` field returned by the sibling `/content` endpoint, the one that downloads the artifact body.

```
md5: string
```